**When to call an Anthropic representative before a copy**

A Windows build below 22000 on the old or the new device (Windows 10, for example) means an administrator should not start copying a user's data yet. The same is true if a `Local\Claude-3p` or `Roaming\Claude-3p` folder exists inside the old device's `C:\Users\<user>\AppData\Local\Packages\Claude_pzs8sxrjxfjjc\LocalCache` folder. Either finding is enough reason to contact the organization's Anthropic representative before the copy. The rule covers Claude Desktop on third-party (3P) on Windows when it uses the MSIX installer.